# Relaying permission waits to Slack with the Python Claude Agent SDK

An agent built on the Claude Agent SDK can end up waiting on a permission request. The SDK reports this through the `Notification` hook, a callback for the agent's system notifications. When a permission request has sat on your `canUseTool` callback for about six seconds, Claude Code runs the hook with the type `permission_prompt`. Python users need Agent SDK v0.2.139 or later for this; the TypeScript minimum is v0.3.233.

The payload is easy to relay. Each notification contains `message`, a description written for people to read, and some also contain a `title`. Slack accepts such text through an incoming webhook URL, which exists once you have added an app to the workspace and enabled incoming webhooks for it. The request body is JSON with a `text` key.

```python
import asyncio
import json
import urllib.request


def _send_slack_notification(message):
    data = json.dumps({"text": f"Agent status: {message}"}).encode()
    req = urllib.request.Request(
        "https://hooks.slack.com/services/YOUR/WEBHOOK/URL",
        data=data,
        headers={"Content-Type": "application/json"},
        method="POST",
    )
    urllib.request.urlopen(req)


async def notification_handler(input_data, tool_use_id, context):
    try:
        await asyncio.to_thread(_send_slack_notification, input_data.get("message", ""))
    except Exception as e:
        print(f"Failed to send notification: {e}")
    return {}
```

The code is split into two functions because `urllib.request.urlopen` blocks. Awaiting the helper through `asyncio.to_thread` runs it in a thread and leaves the event loop free, and the `except Exception` clause prints a failure without raising it. Registered under `"Notification"`, this handler forwards every notification the session delivers, of any type, and each one appears in the channel prefixed with `Agent status:`.